**Listing Claude models with a beta header from the command line**

A shell script that lists models while sending a beta header needs an edit once the `ant` CLI is upgraded for Claude API version `2026-10-21`. A line like `ant models list --beta "$BETA"` relies on a flag that `ant models` no longer takes. The working form goes through the beta command group, `ant beta:models`:

```bash
ant beta:models list --beta "$BETA"
```